**Picking a model from a Remote Control device**

Model selection from a device connected through Remote Control changes the model that the Claude Code session on your machine runs on. It requires Claude Code v2.1.238 or later. The two ways of picking have different reach. A model chosen in the device's model control applies to the current session only. Sending the command below from the device to an interactive session switches the model and also sets your default for new sessions.

```text
/model <name>
```